`inferenceFoundryTenantId` and `inferenceFoundryClientId` are the two keys that an administrator distributes in the managed configuration to set up in-app Entra ID sign-in for Claude Desktop on 3P with Microsoft Foundry. They come from the Microsoft Entra ID app registration, as its Directory (tenant) ID and Application (client) ID. With only these two distributed, the sign-in flow is the default device-code flow. Switching to another flow takes a third key, `inferenceFoundryAuthFlow`, set to `browser` or `broker`.